Subscribing too early, or while video is not ready, is the common cause behind error 2, Internal_Error, in the Zoom Video SDK for Windows. Passing a NULL pointer or a bad HWND, a Windows window handle, typically yields 7, Invalid_Parameter. A method called in the wrong state usually returns 1, Wrong_Usage, while calls that need a `Sleep()` between them produce 8, Call_Too_Frequently. A result of 0 means Success. These pairings come from the error code quick reference that the partner-built Zoom plugin keeps in the anthropics/knowledge-work-plugins repository.